After many Claude Managed Agents sessions have edited the same persistent notes, a developer may need to see how a document reached its current state or get back what it said at an earlier moment. Both are possible, since no change to a memory (a text document in a memory store, which is a beta feature) goes unrecorded, and the records can't be altered. The auditing and the point-in-time recovery rest on these immutable records, which are called memory versions.